Priya runs engineering at a logistics company. Every time a new AI model comes out, her director asks whether they should switch, and she wants to see how other firms decide.

Anthropic's article "How to evaluate new models: four best practices from six teams" answers with working examples. It looked at how six teams test new models against the work they actually do: Optiver, Rogo, Deloitte, Walleye Capital, Factory, and Box. The group consists of a trading firm, a hedge fund, a consultancy, and three software companies. Anthropic's separate guide to evals for AI agents covers the mechanics of graders, trials, and pass rates; this article set out to show what evals, meaning tests of a model's performance, look like in practice. Priya can read how each team approaches the problem and borrow what fits her own work.